The `docket-watcher` managed agent, a template in Anthropic's anthropics/claude-for-legal repository, works through each active litigation matter in turn. It pulls the filings that are new since the last check, maps filing types to candidate deadlines, and cross-references the results against the matter's history and open deliverables. Its two outputs are a docket status report and a structured deadline feed. For coverage, Trellis handles state trial courts and CourtListener / PACER handles federal courts.